Verifying which model answered, and verifying that retried requests use jittered backoff and appear in a count, are both required before hill-climbing a Claude-powered app on an eval. With your own runner, you perform these checks yourself: inspect `model` in a response and make sure that no retry is absorbed unrecorded. The `/claude-api hillclimb` workflow names one runner in which the two assertions are already on by default, `runner-scaffold.mjs`.